**If a Slack workspace has its own instructions for Claude, they replace the broader ones, yes? I'm reading `settings.instructions` from Anthropic's Terraform data source.**

No, instructions add up. In the `anthropic_beta_claude_tag_slack_workspace` data source, `settings.instructions` is a string of instructions for Claude, and the text of every settings level that sets it is joined, broadest first. A narrower level's text comes after the broader text instead of overriding it. This differs from `settings.enabled` or `settings.model`, where the nearest level that sets the value decides.

To see who contributed, read `sources.instructions`, which lists every contributing settings level, broadest first, in the order their text is joined.